**Compliance API and Claude Tag session transcripts**

The Compliance API lets an organization list Claude Tag sessions and read their transcripts. Two conditions apply: the organization is on the Enterprise plan, and it has the Compliance API enabled. A transcript includes the text of prompts, Claude's responses, and tool calls with their results, which makes it one of the places where Claude Tag activity can be audited.